To keep requests small, Bea's Python event-planning bot sends Claude only the newest tool output on each call. A request like "find today's date, then look up what is booked next week" falls apart, because the second step no longer has the date from the first.

A multi-turn tool-use loop on the Claude API depends on the conversation history. When the full `messages` list is sent each time, it holds the complete context, so Claude can build on earlier tool results and use several tools across several turns to answer a complex request. Bea appends to one list and passes it on every call, using her own helpers:

```python
response = chat(messages, tools=[get_current_datetime_schema])
add_assistant_message(messages, response)
if response.stop_reason == "tool_use":
    tool_results = run_tools(response)
    add_user_message(messages, tool_results)
```

Her booking tool's schema joins the `tools` list alongside the date tool.